**NetSuite and Infor M3 compared: the sign of a line quantity**

The join-keys reference for data-consolidate, the skill in Claude for Manufacturing that builds one dataset from a plant's systems, records a difference between two ERP (enterprise resource planning) systems. NetSuite writes sales order and item fulfilment line quantities as negative numbers, representing stock leaving. Infor M3 writes them as positive numbers.

| | NetSuite | Infor M3 |
|---|---|---|
| Sign of sales order and fulfilment line quantities | Negative | Positive |
| Can raise `sign_convention` | Yes | Never |

The `sign_convention` test covers `sales_orders` and fulfilment rows, and its condition is strict: every line of that record type from that source system must be negative. When the condition holds, `qty` carries the absolute value while `qty_verbatim` keeps the signed one. The figures block states the rule once per source system, and a demand total is never negative.

A record type with some negative lines and some positive lines is treated differently. It raises `mixed_sign`, and the skill then leaves every sign as it is and computes no total for that record type until the plant explains what the signs mean.

Both flags follow the general rules for the skill's integrity checks. The tests run in code after the join, row by row, and a failure appears by name in `integrity_flags`, a field that can hold more than one flag for the same row. Neither flag counts as a mismatch class. Neither is a silent fix either: even the switch to an absolute value is flagged, counted in the figures block and reported with example rows.